A weekly look at the calendar and at cases with upcoming deadlines, a catch-up on one case covering its status, recent notes, open tasks and billing to date, and a search for a signed engagement letter with its fee terms pulled out: these three requests show how an attorney might question Claude about MyCase data. They are the "Try asking" examples in the listing for the 8am MyCase plugin, where the Johnson case and the Smith matter stand in as sample names.